Third-party providers work with Claude Code on three surfaces: the command-line interface (CLI), VS Code, and JetBrains. In the JetBrains case, the extension runs the CLI in your IDE's terminal. Claude Code Desktop can connect through an LLM gateway. To run Desktop's Code tab on a supported cloud provider, with Amazon Bedrock and Claude Platform on AWS as examples, use Claude Desktop on 3P.